Amara is prototyping a Zoom app for yoga instructors and wants to write as little layout code as possible. She asks what happens to a participant's video when she leaves the position, size and other settings out.

In the Zoom Apps SDK Layers API, `drawParticipant` places a video feed on the canvas and falls back on these defaults:

- `x` and `y`, the horizontal and vertical position, are `"0px"`.
- `width` and `height` are `"100%"`, with the aspect ratio maintained.
- `zIndex`, the stacking order, is `1`, and a higher value is on top.
- `cutout` (v5.9.3+) takes the context default, the shape set by `defaultCutout` in `runRenderingContext`.
- `cameraModeMirroring` (v5.13.5+), which mirrors video in camera mode, is `false`.

Amara overrides only what her layout needs. To mirror an instructor's own video in camera mode, she sets `cameraModeMirroring: true`, which requires v5.13.5 or later.